A reply in Claude Code that summarizes a fetched web page may skip details that are plainly on the page. Content that Claude never asked about can be left out, because for most pages the WebFetch tool hands Claude an answer to a question rather than the complete text. To inspect that exchange from a terminal session, including what was asked and what came back, use the `Ctrl+O` shortcut.